One irreversible switch can stop a company's internal organization, where its own staff use Claude, from getting the Enterprise Frontier Safeguards (EFS) beta. After it is enabled, there is no way to disable it, and EFS is unavailable to that organization. The setting to leave off in an internal organization that needs EFS is HIPAA readiness.